**Decision guide: turn off, delete, or download a Claude skill?**

Skills add specialized knowledge and workflows to Claude. Customize > Skills shows all of yours: Anthropic skills, which Anthropic creates, tests, and maintains, and the custom skills you have uploaded. Each entry has a brief description and shows when the skill was enabled or uploaded.

**You want Claude to stop using a skill for now.** Use the switch next to it. Disabled skills aren't available to Claude.

**The skill came from your organization's directory (Team and Enterprise).** These are skills installed in Cowork by clicking "Customize" ("Explore" in the new look) in the left sidebar, then "+", the Skills tab, and "Install." Toggle such a skill off and it leaves your sidebar, but the directory keeps it so you can re-enable it later.

**A colleague shared it with you directly (Team and Enterprise).** You can toggle it off whenever you like. If you don't want it at all, delete it from your list.

**You uploaded it and no longer need it.** Click the skill in Customize > Skills to view its details and disable it with the toggle in the upper right corner. Click the "..." button next to the toggle, select "Delete," and click "Delete" in the confirmation prompt. Re-uploading the file adds the skill back if you change your mind.

**You want to keep a copy.** Click the skill, click "..." next to the toggle, and select "Download." Do this before you migrate a personal Claude account to a Team or Enterprise organization, because custom skills don't move in that migration.